**Some entries in my Claude Tag credential list show `read_only: true`. How do I remove those from a script?**

You can't do it from a script using the Claude Tag API (beta, Claude Enterprise only). The API neither updates nor deletes read-only Bundle credentials, such as ones of a type that it can't add. Delete those in claude.ai. Every other credential can be deleted through the API by sending its ID. For a cleanup job, check the flag on each listed credential and hand the read-only ones to a person. The field is `read_only` in the JSON response, `readOnly` in the Java and PHP SDKs, and `ReadOnly` in C# and Go.